**`tool_use` versus `pause_turn`**

In the Claude Messages API, `tool_use` is the stop reason for a call to a client tool, meaning a tool that your own code runs. Claude never reports such a call as `pause_turn`. The `pause_turn` value belongs to a different event: the server-side loop that runs server tools, such as web search, has hit its iteration limit. Because the two values are separate, a `tool_use` branch does not cover paused turns. Any agent loop that uses server tools should also handle `pause_turn`.